**Design note: why SEP-1302 changed so little in MCP governance**

SEP-1302, created on 2025-08-05 and now Final, formalized two kinds of community group for the Model Context Protocol (MCP). It is a historical record of the design as accepted.

*Inputs.* The design grew out of experience with two earlier arrangements. One was the informal Community Working Groups in the CWG Discord, where members proposed groups in #working-group-ideation and moderators created channels. The other was the Steering Committee Working Groups, which Lead Maintainers usually created informally. For outside precedent, the proposal points to W3C's Working Groups and Interest Groups.

*Two group types.* Requests to CWG showed two motivations. A group like `search-tools` formed to collaborate on a deliverable. A group like `enterprise` formed because people shared interests and wanted a sub-community, without specific deliverables yet. The first kind became the Working Group and the second the Interest Group.

*No new leadership machinery.* The proposal deliberately avoided new elections, appointments or other notions of leadership. Community moderators give the thumbs-up to new groups, core maintainers can veto, and maintainership status is left as it was. The facilitator, who helps shepherd a group's discussion and collaboration, is a new notion, but it is self-nominated and so needs no governance process. Core Maintainers keep the right to modify the Facilitator and Maintainer lists of any Working Group or Interest Group whenever they choose.

*Migration.* Existing CWG and Steering groups only had to be sorted into "working" or "interest". Whatever already functioned well inside a group's structure could stay.